Porting a lead-enrichment backend away from TypeScript, an engineer reaches the line that takes the spending ceiling off a job: `budget: null`. The team hasn't settled on Go, Java, Rust or PHP, and he needs the equivalent in each.

That line removes the budget from a Claude Managed Agents (beta) session. These four SDKs each express the null in a special form:

- Go: `Budget: param.NullStruct[anthropic.BetaManagedAgentsBudgetLimitParam]()`
- Java: `.budget(Optional.empty())`
- Rust: `.budget(Nullable::Null)`
- PHP: `requestOptions: ['extraBodyParams' => ['budget' => null]]`

All four send `"budget": null` in the session update, which removes the cap and automatically resumes any work that paused on reaching it. The step is irreversible in every language. A session accepts a non-null budget only while it still has one, so a removed budget can't be re-added.